**Q: Zoom Phone external contacts: what operations exist, and what are their operation IDs?**

The External Contacts tag of the Zoom Phone API has five operations, as listed in the Phone reference of the partner-built Zoom plugin for Claude in anthropics/knowledge-work-plugins.

On `/phone/external_contacts`, GET lists contacts (`listExternalContacts`) and POST adds one (`addExternalContact`). On `/phone/external_contacts/{externalContactId}`, GET returns a contact's details (`getAExternalContact`), PATCH updates the contact (`updateExternalContact`) and DELETE removes it (`deleteAExternalContact`).

Watch the spelling of two IDs: the get and delete operations include an extra "A" (`getAExternalContact`, `deleteAExternalContact`), and the update operation does not.